**Supported releases of the Claude Enterprise MCP tunnel stack**

The supported releases are Helm chart 3.0.0 and every later chart. Anthropic's support also covers the images that belong to those releases; for release 3.0.0 of December 15, 2026, those were the proxy image `tunnel-gateway` `v1.0.0` and the tunnel client image `tunnel-client` `v0.4.9`. The minimum can go up over time, and Anthropic gives notice before raising it.